A user of Claude apps who wants to see which packaged expertise Claude is drawing on can look at its chain of thought, where that shows up while Claude works. Nobody has to pick anything by hand, since Claude chooses what is relevant from the task itself and invokes it automatically. The folders of instructions, scripts, and resources being invoked are Anthropic's Agent Skills.